The mobile lead for a regional gym chain has set up a Zoom Virtual Agent campaign, yet when she opens the help screen in the chain's phone app, nothing appears. That screen is a WebView, a web page displayed inside a native Android or iOS app.

For a campaign that is configured but not showing, the Zoom plugin in Anthropic's knowledge-work-plugins repository gives two checks in its Virtual Agent troubleshooting guide. The first applies when an Android or iOS WebView is in use, as it is here: confirm that the campaign's targeting includes mobile. The second is to validate the network responses from the style/config API.

So she opens the campaign's targeting and makes sure mobile is included. Then she inspects the app's network traffic and examines what the style/config API calls return.